`external_key_id` is a String attribute of the `anthropic_beta_workspace` data source in the Anthropic Terraform provider. It holds the ID of the customer-managed encryption key (CMEK) configuration used for the Workspace; when it is set, data stored for that Workspace is encrypted with the referenced key. Setting the field requires CMEK to be enabled for the organization. Key configurations are created with the External Keys API.